Ten minutes after a successful deploy, the engineer behind a chess-coaching app notices that he hashed a misspelled bucket name. Nobody has tested the setup yet, and he wonders whether an in-place update will do.

For an Enterprise Frontier Safeguards (EFS) Amazon S3 stack on Claude Platform, a wrong `RoleDigest` (the 20 characters in the role names) is corrected before "Test setup" has passed by deleting the stack and its unused bucket, then deploying again.

The stack must be named `anthropic-storage-<RoleDigest value>`, so the right digest goes in both the stack name and the parameter. A mismatch produces an error about `Fn::Select` and changes nothing. A stack that has some other name cannot take the file; it is kept as it is while its owner contacts Anthropic.

Later on, changing `BucketName`, `OrganizationId` or `UserProfileId` cuts off Anthropic's access to that bucket.